**Run endings that leave a Ruby tool conversation unsummarized**

Reaching `max_iterations` or using `break` in the block ends a run of the Anthropic Ruby SDK's beta tool runner without the scheduled summary. A warning accompanies two further cases. One is a final turn cut off, as with `stop_reason: :max_tokens`, leaving tool calls unexecuted. The other applies under the resumption beta (`resumption-2026-10-08`), when thinking or a server tool's call or result is the turn's last complete block and you appended no message to the thread afterwards. In all of these, the compaction requested through `#compact_before_next_turn` (`compact-2026-09-04` beta) is skipped.